A compliance officer at a regional hospital is asked whether nurses may summarize patient charts with Claude, and she isn't sure whether the standard product is enough.

One question settles it: will the organization process protected health information (PHI) through Claude? If the answer is yes, as it is for patient charts, the hospital needs the HIPAA-ready Claude Enterprise offering with a Business Associate Agreement (BAA). The offering, available on Enterprise plans only, combines three things: the BAA, functionality, and safeguards designed to support an organization's HIPAA compliance requirements. Turning it on doesn't place every feature under the BAA, so the nurses should handle PHI only in covered features. The Implementation Guide for HIPAA Entities on the Anthropic Trust Center lists each feature's status.